**Once my stream of schema-constrained JSON from Claude finishes, can I hand it straight to the parser?**

Look at the stop reason first. In a streamed Claude API response that uses structured outputs (JSON outputs through `output_config.format`, or strict tool use through `strict: true`), the stop reason is delivered in the `message_delta` event. Read it there before you parse the output or act on it.

The stop reason tells you why the response ended, and a response doesn't always end because the JSON is complete. A refusal can cut it short, and so can the token limit. Collect the streamed pieces, check the stop reason in `message_delta`, and only then pass the result to the next step of your code.